`client.beta.messages.create` is the Claude TypeScript SDK call for compaction, the beta feature that summarizes earlier context server-side on Fable / Mythos 5/5.1/5.2, Opus 4.6+ and Sonnet 4.6+. It takes `betas: ["compact-2026-01-12"]`. The surrounding types come from the beta namespace too: `Anthropic.Beta.BetaMessageParam[]` for the history and `Anthropic.Beta.BetaTextBlock` for text blocks.

```typescript
const messages: Anthropic.Beta.BetaMessageParam[] = [
  { role: "user", content: "Help me build a Python web scraper" },
];

const response = await client.beta.messages.create({
  betas: ["compact-2026-01-12"],
  model: "claude-opus-5-6",
  max_tokens: 16000,
  messages,
  context_management: { edits: [{ type: "compact_20260112" }] },
});

const textBlock = response.content.find(
  (b): b is Anthropic.Beta.BetaTextBlock => b.type === "text",
);
```